**Do block indexes continue across resumed streams?**

*My paused Claude API stream stopped at index 1, so I expected the resumed one to carry on at 1. I also discard replayed deltas to avoid duplicates.*

Both assumptions need changing. In the Resumable Messages beta, every response numbers its blocks from `index` 0, so a block cut off at index 1 can return at index 0. Assemble each response's blocks on their own.

Use all deltas when you do, including those marked `"replayed": true`, which repeat output the paused response returned. The resumed stream resends the incomplete block from its start. If it replays "An ind" and then sends "ex speeds up", you need both to get "An index speeds up". Skipping replayed deltas applies only to your display, for output already shown.